A Model Context Protocol (MCP) client that receives a resource from a long-running tool faces two questions without a standard answer: should the resource be shown to the model or polled by the application, and which tool call does it belong to? Each server would set its own convention, as happens with the `start_tool` and `get_tool` split. SEP-1686 (Tasks), created 2025-10-20, raised these problems with the resource-based approach, in which clients subscribe to a linked status resource. It left servers free to use that convention and offered tasks as the standardized alternative.